**I'm drawing a sequence diagram for Linked billing. Who acts first, and which parts repeat?**

You act first. In Linked billing, a beta feature of Claude Platform OAuth, the order is:

1. You create a user profile, a record in your organization that represents the customer.
2. Someone at the customer clicks the "Link your Claude organization" button in your product and approves your app on Claude's approval page. That person needs the Admin or Billing role in the customer's Claude organization.
3. Your back end sends the customer's Claude API requests as your app's operator service account, a non-human account in your own organization.

The link happens once per customer. The repeating part is the payer decision, which you make on each request.